An integration manager's team keeps everything in Google Sheets on a shared Drive, while the last reviewer they worked with delivered only an Excel file. Before requesting a review of supplier agreements, she wants to know what format will come back and where it will land.

The tabular-review skill, from the corporate-legal plugin in Anthropic's claude-for-legal repository, settles this at the start of the workflow. It tells Claude to ask which the team works in, Excel (`.xlsx`) or Google Sheets. Whichever she picks, CSV and markdown versions are always written as fallbacks. The output goes to the deal folder, to Drive or wherever the user says. She can answer Google Sheets and name her team's Drive as the destination, and the CSV and markdown copies are written as well.